The `dpa-review` skill, part of the privacy-legal plugin in Anthropic's claude-for-legal repository, has Claude run a "defensive review" when the user's company is the processor under a customer's Data Processing Agreement (DPA). Its reasoning is that customer DPAs try to push operational burden onto the processor. Claude compares each of the customer's asks to the team's DPA playbook. Where an ask falls outside the playbook, Claude is told to push back to the team's standard position, taken from the plugin's config CLAUDE.md file, and to be ready to fall back to the acceptable position.